Two terminals are needed to confirm that an environment key caused a failed `helm upgrade` of self-hosted Claude Managed Agents on Kubernetes. One repeats the server's `helm upgrade`. The other reads a log during the wait. Before you begin, look up the environment's name in the `environments` section of your server values file, and store the server Deployment's name in `$server` in the terminal that will read the log. The command for that terminal targets the environment's Job:

```bash
kubectl -n cma-server logs job/$server-environment-<environment-name>
```